**Multi round-trip requests and task creation (MCP Tasks extension)**

Multi round-trip requests (MRTR) can be used together with task creation in SEP-2663, the Model Context Protocol (MCP) Tasks Extension proposal created 2026-04-27. A server that does so SHOULD resolve every MRTR exchange synchronously before it responds with `CreateTaskResult`, the handle indicating that a request will be processed asynchronously. One case is a tool that requires elicitation over `InputRequiredResult` before it creates a task. The ordering is a SHOULD-level recommendation. SEP-2663 has Final status, and authoritative requirements are in the current specification.